**Any loophole for hand-editing `instructions` or `model` under Claude Tag read-only mode?**

One. The edit goes through when two conditions hold together: the target is a group direct message, and the change is made in Slack. Editing the same group direct message from claude.ai is refused. So is a manual edit of either setting on a channel, a workspace, or the Slack defaults (Claude Tag's **Slack** page in claude.ai).

Because the later change wins, such an edit in Slack can replace what you set through the API. Read-only mode comes with the Claude Tag API, which is in beta and limited to Claude Enterprise organizations.